Features that have not yet joined the standard API are opened with beta headers, and agent building on Claude Platform is currently in that position. Whether a developer works on the Claude API or on Claude Platform on AWS, the status is beta and a header is required. For Claude Managed Agents, the header value to supply is `managed-agents-2026-04-01`.